**Runbook: a terminal for one cURL request to the sessions API**

Use this procedure when you need to create a Claude Managed Agents session by hand with cURL, for example to send a self-hosted environment a session that has an S3 path in its `metadata`. Managed Agents is in beta and uses the header `managed-agents-2026-04-01`. The procedure authenticates with an access token that cURL reads from the `ANTHROPIC_AUTH_TOKEN` environment variable.

**Prepare federation.** Workload Identity Federation lets a workload present its own identity token and receive a Claude API access token in return. Set it up and keep the default scope, which is `workspace:developer`.

**Make the exchange.** Trade the workload's identity token for an access token. This second step produces the value that the cURL request needs.

**Open a dedicated shell.** Assign the access token to `ANTHROPIC_AUTH_TOKEN` in that shell alone, and run the request from it.

**Why the separate shell matters.** The variable has priority over federation settings. Where both are present, `ANTHROPIC_AUTH_TOKEN` wins, so a value set more widely than the cURL shell would override federation for other work that is meant to use it. A shared shell profile is the wrong place for it.

**If federation isn't set up.** A federated access token is not the only way in. The Claude API takes other credentials too, an API key among them, so a request that creates a session with file references in `metadata` can be authenticated that way.